An unexpected checkbox blocks the save button. An admin is turning on Enterprise Frontier Safeguards (EFS), a Claude Platform beta, for an internal release-notes generator, and is sure that the same box was ticked last week for another workspace.

The repeat is intended. When an organization that already has EFS access holds both a Legacy Zero Data Retention (ZDR) arrangement and a Business Associate Agreement (BAA) with Anthropic, the Claude Console shows a required checkbox about protected health information (PHI) each time EFS is turned on for a workspace.

Before ticking it, the admin should confirm what the workspace handles. A workspace that handles PHI must not move to EFS. EFS is not a HIPAA-eligible service, the BAA doesn't cover it, and PHI must not be sent to a workspace that uses it.